The MCP Server Card Working Group does not work on changes to the Model Context Protocol initialization handshake or to its transport layer. Its charter places both out of scope. The group concentrates on defining the Server Card, the document format the card follows, and the way clients discover the card for a given server.